At a wholesale bakery, the order-forecasting agents are paused mid-install: the server knows about the new outbound proxy, the dispatcher is stopped, and the sandboxes haven't been switched over.

The final step for the egress gateway (`cma-egress`) of self-hosted Claude Managed Agents on Kubernetes happens in `cma-values.yaml`. Run `kubectl -n cma-server get svc` to see the server's two Services, which a new install names `cma-server` and `cma-server-egress`. Set `egress.mode` to `gateway`, add a `gateway` block with the two printed names, and keep the file's other `egress` values:

```yaml
egress:
  mode: gateway
  gateway:
    serviceIP: 34.118.224.53   # the address chosen for the gateway
    serverService: cma-server
    serverEgressService: cma-server-egress
    apiServerCIDRs:
      - 203.0.113.10/32        # the cluster's API endpoint
```

`kubectl get endpoints kubernetes -n default` prints the endpoint's addresses and port. A port other than 443 also needs `egress.gateway.apiServerPort`, except where Amazon VPC CNI enforces network policy. This upgrade also restarts the dispatcher:

```bash
helm upgrade cma kubernetes/chart --namespace cma -f cma-values.yaml --wait
```